Priya manages a fleet of Linux build servers, and many already hold an AWS profile called `dev-bedrock`, left over from old scripts. That is also the name in her Claude Desktop `inferenceBedrockProfile` setting. She is about to roll out a Claude Desktop update and is looking for the switch that stops SSH sessions from picking up those old profiles.

No dedicated switch exists. On Amazon Bedrock, from Claude Desktop 7.37095.0, the Claude Code engine in an SSH remote session signs in with the profile of the configured name on the host. This behavior has no configuration key of its own, and it covers every Linux or macOS host that `sshHostAllowlist` allows. A matching profile already on a host is used as it is, so Priya should inspect each allowed server's AWS files before she updates Claude Desktop.